**Our hillclimb variant is tagged "mixed". I read that as mixed results, some wins and some losses. Correct?**

No, the chip concerns models and says nothing about scores. A `Variant` in a `hillclimb/v2` `state.json` has an optional `model` field that holds the distinct `row.model` values found in that variant's rows:

```ts
model?: string | string[]
```

It can be a single string or an array of strings. When it contains more than one model, `report.html` puts a "mixed" chip on the variant. Your variant's rows therefore came from at least two different models, and the `model` field in `state.json` lists which ones. For how the variant fared against the baseline, look at its scores and deltas.